A developer building a tide-and-fishing-report writer on EC2 has fetched an AWS identity token and decoded it. She now wants to know which value tells Anthropic that the caller is her report worker.

That value is the `sub` claim. Workload Identity Federation lets an AWS workload reach the Claude API by exchanging an AWS-signed token, and a token from the AWS STS `GetWebIdentityToken` API carries the calling IAM role's ARN in `sub`, shaped `arn:aws:iam::<account>:role/<role-name>`. A federation rule is the Anthropic resource that maps matching tokens to a service account. It checks `sub` through the `subject_prefix` field inside its `match` object:

```json
"match": {
  "subject_prefix": "arn:aws:iam::123456789012:role/report-worker",
  "audience": "https://api.anthropic.com"
}
```

She substitutes her own account number and role name. She writes out the exact ARN, because a rule should be as specific as the workload allows.